The earnings-analysis skill in Anthropic's anthropics/financial-services repository assigns each part of its earnings update report to specific pages. Page 1 carries the earnings summary and quick takeaways. Detailed results analysis fills Pages 2-3, and key metrics and guidance follow on Pages 4-5. The updated investment thesis takes Pages 6-7, while valuation and estimates occupy Pages 8-10. Pages 11-12 are reserved for an appendix, which is added only if needed.